**Full admin rights, same tool rules as the team**

A hospital supplier's CIO wants her deputy to administer Claude fully, yet she also wants him on the same models and connected apps as the rest of IT. Making him an Owner breaks the second goal, because Owners get their permissions from the Owner role directly and skip custom roles.

Owner access (beta), a custom role permission on Claude Enterprise plans, removes that trade-off. It gives a custom role all the admin permissions of an Owner, while the user's capabilities, connectors, and models are still governed by the custom roles assigned to their groups. It matches the Owner role, not the Primary Owner role.

The CIO turns on Owner access on a role's Permissions tab. It applies to the deputy once his role is "Custom" and he belongs to a group assigned to that role.